A Zoom Team Chat chatbot can tell when it is being set up, installed or uninstalled by the event name in the webhooks Zoom sends it. Removal of the bot from an account arrives as `app_deauthorized`, and its addition to an account arrives as `bot_installed`. Configuring or changing the URL that receives webhooks, something that happens only during setup, produces `endpoint.url_validation`. All three names appear in the events table of the Zoom plugin's Webhook Architecture guide.